# Questions about deny rules in Claude Code server-managed settings

Server-managed settings let Owners on Claude for Teams and Claude for Enterprise plans deliver Claude Code configuration from Anthropic's servers. A common use is a list of deny rules under `permissions`:

```json
{
  "permissions": {
    "deny": [
      "Bash(curl *)",
      "Read(./secrets/**)"
    ]
  }
}
```

**Does `Bash(curl *)` stop every use of curl?**
No. The match depends on the command text: it catches `curl` as Claude writes it, and the wrapped form `sh -c 'curl …'` falls outside the rule.

**What restricts network access regardless of how a command is written?**
A sandbox block with `allowManagedDomainsOnly` provides network enforcement that is independent of the command text.

**Is a file covered by a `Read` deny rule closed to every program?**
It isn't. When `Read` rules are the only control, programs such as scripts and MCP (Model Context Protocol) servers remain able to open the denied files.

**How does an admin control the MCP servers in use?**
By setting a managed MCP allowlist, which limits the MCP servers that developers can run.

**How soon does a new deny rule reach a developer?**
Claude Code pulls server-managed settings at startup and polls for them hourly during a session. A saved rule arrives at whichever comes next, a startup or a polling cycle. To confirm that it is active, the developer can restart Claude Code and run `/permissions` to view the effective permission rules.